**Q: Main calls for a custom UI where Zoom's Windows Meeting SDK draws the video?**

For this SDK-rendered approach, the Meeting SDK (Windows) skill in the partner-built Zoom plugin (anthropics/knowledge-work-plugins) lists these key APIs:

- `CreateCustomizedUIMgr()` / `DestroyCustomizedUIMgr()`
- `ICustomizedUIMgr::CreateVideoContainer()` / `DestroyVideoContainer()`
- `ICustomizedVideoContainer::CreateVideoElement()`
- `IActiveVideoRenderElement::Start()` / `Stop()`
- `INormalVideoRenderElement::Subscribe(userId)`
- `IVideoRenderElement::SetPos(RECT)` / `Show()` / `Hide()`

The UI manager creates the video container, and the container creates video elements. An active element is started and stopped, a normal element is subscribed to a user ID, and elements are positioned with a `RECT`, shown or hidden. Custom UI mode (`ENABLE_CUSTOMIZED_UI_FLAG`) must be on.